While tidying a fitness-coaching app, Lena moved all her variable setup to the top of the file. Now the object she uses to turn on the camera is empty, although nothing else changed.

That object is the media stream of the Zoom Video SDK for Web, and Lena now asks for it too early. `client.getMediaStream()` works only after `await client.join(...)`. Called before joining, it returns `undefined`; the Zoom plugin in anthropics/knowledge-work-plugins lists this as a common mistake.

Her current, wrong order:

```javascript
const stream = client.getMediaStream();  // Returns undefined!
await client.join(topic, signature, userName, password);
```

The correct order:

```javascript
await client.join(topic, signature, userName, password);
const stream = client.getMediaStream();  // Works!
```

Once the stream is fetched after the join, she can call `await stream.startVideo()` and `await stream.startAudio()` on it.